**How many missing values before /explore-data complains about a column?**

There are two levels. When identifying data quality issues, the /explore-data skill in the data plugin of Anthropic's knowledge-work-plugins repository flags high null rates this way: a column with more than 5% nulls gets a warning, and a column with more than 20% nulls gets an alert. A column that is 12% null would therefore draw a warning, while one that is 30% null would draw an alert. The null count and null rate are profiled for every column, whatever its type.